**Q: Which ID is positional when I fetch, change or remove a single workspace member in the Anthropic Go SDK?**

It is the user ID, not the workspace ID. In the Anthropic Go SDK (anthropic-sdk-go), three methods on `client.Organization.Workspaces.Members` target /v1/organizations/workspaces/{workspace_id}/members/{user_id}, and each takes a context, `userID string` and a params struct:

- `Get` sends GET, takes `anthropic.OrganizationWorkspaceMemberGetParams`, and returns `*anthropic.WorkspaceMember`.
- `Update` sends POST, takes `anthropic.OrganizationWorkspaceMemberUpdateParams`, and returns `*anthropic.WorkspaceMember`.
- `Remove` sends DELETE, takes `anthropic.OrganizationWorkspaceMemberRemoveParams`, and returns `*anthropic.OrganizationWorkspaceMemberRemoveResponse`.

Each also returns an error. `Add` and `List` on the same service differ, because their string argument is the workspace ID.

```go
var body anthropic.OrganizationWorkspaceMemberRemoveParams
removed, err := client.Organization.Workspaces.Members.Remove(ctx, userID, body)
```